**From an endpoint URL to tools an agent can call**

External tools, data sources, and services become available to an agent once it is pointed at a remote server that speaks a standardized protocol. The developer supplies the server's endpoint URL, and the agent gets access to what that server exposes. The protocol is the Model Context Protocol (MCP), and the Claude Managed Agents capability that makes the connection is the MCP connector, currently in beta. Developers on Amazon Bedrock work with AgentCore Gateways in place of server URLs.